The working directory of an agent in Claude Managed Agents (beta) defaults to `/workspace`. This is a different place from `/mnt/session/uploads/`, where file resources (Files API uploads attached to the session) are mounted. Those mounted files are read-only, so the agent cannot edit them in place. When a task calls for changing one, the agent writes the modified version to a new path and the mounted original stays as it was uploaded.